# Practice level and matter level compared

The employment-legal plugin in Anthropic's claude-for-legal repository works with two layers of context. The practice level is the practice profile in `~/.claude/plugins/config/claude-for-legal/employment-legal/CLAUDE.md`. The matter level is one client engagement, described in `matters/<slug>/matter.md` and managed by the matter-workspace skill.

| | Practice level | Matter level |
|---|---|---|
| File | `CLAUDE.md` | `matter.md` |
| Playbook | The practice playbook | Overrides for this matter alone |
| Active matter | Holds the `Active matter:` line | Named on that line by its slug |

**What the matter file holds.** The `matter.md` template puts a role-dependent work-product header first, set by the plugin configuration. Slug, opened date, status and a confidentiality level of standard, heightened or clean-team follow. Below them are Parties, Matter type, Key facts in 2–5 sentences, Matter-specific overrides, Related matters and Notes on confidentiality.

**Where the layers differ.** Matter-specific overrides is the place for a departure from the practice-level playbook that applies to this matter and to no other. The template offers three samples:

```markdown
- [e.g., "LoL cap: client requires 24 months, not house standard 12."]
- [e.g., "Tone: relationship-preserving — counterparty is a strategic partner."]
- [e.g., "Governing law: must be English law, not Delaware."]
```

**Returning to the practice level.** To detach from any active matter and work at practice level only, the user runs:

```
/employment-legal:matter-workspace none
```

The skill instructs Claude to write `none — practice-level context only` as the value of `Active matter:` in the practice-level CLAUDE.md and to confirm with the user.